An in-house lawyer faces a stack of supplier contracts and confidentiality agreements in the same month that her company is buying a competitor. Two of Anthropic's practice-area plugins for Claude match these two workloads. Commercial Legal reviews vendor agreements and NDAs against the team's playbooks, and it routes escalations with a plain-language summary for business stakeholders, so the sales or procurement lead can follow the issue. Corporate Legal handles M&A: diligence across the data room, disclosure schedules, board consents, and the closing checklist. Outside of deals, Corporate Legal can be configured for board work, public-company governance, or entity compliance. Like the rest of Anthropic's 12 legal plugins, both begin with a short setup interview that learns the team's practice.